**How do I force one repository URL in Claude Code's OpenTelemetry data?**

*Half the team clones over HTTPS, half over SSH, and our Claude Code metrics list the same repo under two URLs. Can I set the value myself?*

Yes. Claude Code normally derives its repository attributes (the `vcs.*` keys, enabled with `OTEL_METRICS_INCLUDE_REPOSITORY=true` on v2.1.269 or later) from the `origin` remote. To replace a derived value, declare that key in `OTEL_RESOURCE_ATTRIBUTES`, the environment variable for custom attributes.

Watch for one side effect with the URL key. As soon as you declare `vcs.repository.url.full`, Claude Code reports nothing but the `vcs.*` keys you declared. If your dashboards also use `vcs.owner.name`, `vcs.repository.name`, or `vcs.provider.name`, list each of them in `OTEL_RESOURCE_ATTRIBUTES` next to the URL, or they won't be reported.